**Claude Code Q&A: the first TypeScript and Python SDKs**

*Which release brought the Claude Code SDKs, and what were the packages called back then?*

Version 1.0.23 released both. The TypeScript SDK was used by importing `@anthropic-ai/claude-code`. The Python SDK was a package named `claude-code-sdk`, and the release note gave this command to get started:

```bash
pip install claude-code-sdk
```

One SDK change came just ahead of that announcement. Version 1.0.22 had renamed `total_cost` to `total_cost_usd`, so `total_cost` is the name from before 1.0.22 and `total_cost_usd` is the one that replaced it.